**One cause, two different outcomes at login**

Two analysts at different companies sign in to Claude through OneLogin. Hana passes her company login and is then told "Account creation is blocked". Marcus gets in, but finds himself in a free personal account rather than his employer's organization.

Both can result from a OneLogin SSO/SCIM email mismatch, which affects Enterprise plans and Console organizations using SCIM provisioning (seats created from OneLogin profiles). The person authenticates through single sign-on (SSO), but Claude cannot find a provisioned account with a matching email. The outcome depends on one setting. If organization creation is restricted, which is recommended, the person is blocked entirely, as Hana was. If it is not restricted, the person bypasses the organization and creates or lands on a free personal account instead of the provisioned seat, as Marcus did. Both should ask their admins to compare the SCIM and SAML email mappings.